When joining a session or handling session events goes wrong in a Zoom Video SDK app made with Unity, three things deserve a look. One is token validity. Another is the binding order of the Unity wrapper's events. The third is the Unity scene lifecycle, which must not drop event handlers that are still active. These checks are the ones recommended for join/session event issues by "Unity Common Issues", a guide in the Zoom plugin for Claude found in Anthropic's `knowledge-work-plugins` repository on GitHub.